**Q: Where does the money go when Claude Opus 5.5 consults Claude Fable 5.1? Does Opus's own share of the bill at least shrink?**

It barely moved in Anthropic's measurement. On the internal 370-task agentic-coding benchmark (September 19 to 20, 2026, five attempts per task), Claude Opus 5.5 at `high` effort served as the executor, the model doing the work, and the released Claude Fable 5.1 served as the advisor it consulted. The executor's share was $1.36 USD per attempt, against $1.38 for Claude Opus 5.5 running alone at `high`. The consultations then added $1.55 per attempt, more than the executor itself spent. The pairing's reported total was $2.92 per attempt, and advisor calls in this benchmark used no prompt cache.